Every chat that Brian opens about his bakery's newsletter begins with the same pasted paragraph: friendly tone, short sentences, British spelling. He stores it in a notes app and sometimes forgets to include it.

Project instructions in a classic Claude project replace that habit. They tell Claude how to behave and respond, and Claude uses them for all the chats within the project.

Setting them up takes three steps. Brian opens his newsletter project and clicks "Set project instructions." He writes in the rules on tone, sentence length and spelling. Then he clicks "Save instructions."

The project's name and description are no substitute, because Claude has no access to them. With the instructions saved, Brian can open a new chat in the project and ask for next week's draft directly.